**Guest restrictions in multi-workspace Enterprise Grid channels**

If your organization restricts Claude in channels that contain Slack guest accounts, a channel shared across several workspaces of a Slack Enterprise Grid can be one where Claude is unable to confirm whether guests are present, so it doesn't respond. The first thing you may get from Claude Tag, Claude's Slack app, is a notice that begins "This channel is shared across multiple workspaces, and Claude can't verify whether it includes guests" and ends by saying that Claude can't respond there.